**Four questions and a plan come first**

Testing effort levels, models and prompt edits against an evaluation set costs money, so a developer needs to see the scope in advance. One tool on Claude Platform shows it: four questions, then a plan, and no spending until the developer approves. In Anthropic's first tau2-bench retail search on September 6, 2026, the last question began:

```
One pass over the full set is 114 cases x 1 rep on claude-opus-5, roughly 22 minutes.
```

The tool that asked this is `hillclimb`, the Claude API skill's command for finding a cheaper or better configuration.